An engineering manager, Adaeze, is reviewing her tooling budget. Her team already pays for a static code analyzer and a checker for vulnerable libraries, and peers review every merge. She asks whether a new AI-driven security scan lets her cancel any of them.

The README for the Claude Security plugin for Claude Code answers no. It says Claude Security reasons about code the way a human security researcher does, and that this complements SAST (static application security testing), dependency scanning and code review rather than replacing them. The plugin's agents map the architecture, build a threat model, hunt across components and verify each finding before reporting it. By the README's account, that work sits beside Adaeze's existing checks, so she keeps all three and adds the scan, started with `/claude-security` in a Claude Code session.